An eval meant to compare models, prompts or configurations on the Claude API is only useful if its collection of cases can tell those systems apart. An auditor tests for this at the level of the whole set, and also looks at the request each case makes and at its definition of correctness. All three questions come down to whether the cases are right, and in an eval health audit they are grouped under the name task design.